When a business owner has saved no document format, Anthropic's Small Business plugin still has a fixed answer for the skills its format rules govern. The same answer applies if the owner picked "whichever fits the moment," since that option counts as having no preference. No extra files are made alongside the result unless a specific downstream mechanism needs a real file. What the owner receives is a house-style HTML artifact, the default set in `shared/document-format.md`.